Port 443, HTTPS, and whole hosts are the three things to get right when an administrator opens a proxy and firewall for Claude Code. A rule limited to particular paths on `api.anthropic.com`, for instance, is the wrong shape, because the entire host should be permitted. Browser sign-in may also reach hosts beyond the ones Anthropic lists as required. These are the network access requirements for preparing computers for Claude Enterprise's HIPAA configuration.